**The one extended-thinking-only model with an effort control**

Among Claude models whose only thinking mode is extended thinking, exactly one also lets a developer pick an effort level. On that model neither setting replaces the other. A task first gets an effort level, which governs the work put into the full response, and then a thinking token budget matched to how deeply it must be reasoned through. The budget is `budget_tokens`, and the model is Claude Opus 4.5 (`claude-opus-4-5-20251101`), which Anthropic-operated platforms list as deprecated.